**We're on a Team plan. Can I just switch on local threads for my Claude Code project myself?**

Not entirely on your own. In Claude Code Projects (public beta), a thread that runs on your computer does so as a Remote Control session, meaning a Claude Code session in one of your local folders. On Team and Enterprise plans, Remote Control has to be on for the whole organization first, and the person who turns it on is an Owner.

If it's off, ask an Owner to enable it. After that, you connect the folder yourself, from the Claude desktop app or with `claude remote-control` in a terminal, using Claude Code v2.1.302 or later on that computer.